**Am I right that Rogo planned to take Felix past deck-making and into the whole deal process?**

Yes. Asked by Anthropic what was next, Head of Product Strib Walker said Rogo was extending Felix, its agent orchestrator for financial workflows, and the broader platform deeper into the work financial institutions do. The scope he described was "not just material creation, but the full arc of a deal process, from origination through execution." Walker said Claude's strengths in long-context reasoning and artifact generation were a part of what makes that possible; the versions he named as integrated into Rogo were Claude Opus 4.7 and Sonnet 4.6. Rogo expected the workflows it takes on to get longer and more complex.